**Popular open-source system prompt: is it already cached for everyone?**

*I'm using a widely copied agent template with Claude, word for word. Thousands of people send that text, so my first call should be a cheap cache read, right?*

No. Claude prompt caches are isolated by organization, and two different organizations never share one, even when their prompts are identical. Other people's traffic does nothing to warm your cache, and your entries are never read by them.

Expect your first request with `cache_control` to create the entry, reported in `cache_creation_input_tokens`. Later matching requests within the cache lifetime report `cache_read_input_tokens`. On the Claude API, Claude Platform on AWS and Microsoft Foundry the boundary is narrower still, because each workspace within an organization builds its own cache.